A short-lived access token that acts as a service account in one Claude API workspace is what a matching GitHub Actions run gets in exchange for its OIDC token. The exchange is defined by an `anthropic_federation_rule` in the Anthropic Terraform provider. Apart from `match`, it carries a `name`, the `issuer_id`, an `oauth_scope`, the `workspace_id`, and a `target` naming the account. Since the workflow authenticates with this rule, an output publishes its ID.

```hcl
target = {
  service_account = { service_account_id = anthropic_service_account.ci.id }
}
```

```hcl
output "federation_rule_id" {
  value = anthropic_federation_rule.deploy.id
}
```